# What Claude sees of an MCP tool

An MCP server exposes tools, which are operations that Claude can call. From Claude's side, a tool written with the MCP Python SDK consists of a definition that Claude reads and the results that come back. The Python code itself is never visible to Claude.

**The definition.** The SDK builds it from the function: the function name becomes `name`, the docstring becomes `description`, and the type hints become the types in `inputSchema`, the list of inputs Claude can send. These three parts are what Claude relies on to make a correct call, so each must be clear.

Defaults decide which inputs are optional. Take the parameters `day: date, hour: int, people: int = 1` of a tool named `find_available_rooms`. The schema gets `"required": ["day", "hour"]`, which Claude must always supply. The third input appears as `{"type": "integer", "default": 1}` and can be left out.

**The result.** All of a tool's output goes into Claude's context. A well-designed tool therefore passes along only useful fields. The fictional booking API behind this tool reports each room's floor and cost center, yet the tool returns just this:

```json
{"available_rooms": [{"id": 3, "name": "Room 215", "seats": 12}]}
```

**The scope.** Tools should match the tasks people ask Claude to do, not the API's endpoints. "Find a room for six people at 10 a.m." is one task that draws on two endpoints. A tool per endpoint would cost Claude two calls, while a tool per task calls both endpoints itself and answers in one.